# Onboarding memo: how our service streams tool calls from Claude

Welcome to the team. Our backend uses the `anthropic` Python SDK, and you will meet two streaming styles in the codebase.

Most features call `client.beta.messages.tool_runner(..., stream=True)`. Start there for new work. One older module runs a manual loop over `client.messages.stream()`. That pattern is appropriate only where the tool runner is not in use and tokens must still stream alongside tools.

Both styles enable eager input streaming, so tool arguments appear while they are being generated. The price is that the server stops validating those arguments. The SDK's tolerant parser will return a partial object when input is truncated, which the manual module detects through `stop_reason == "max_tokens"`. It may also return a silently truncated object for malformed JSON, so we validate parsed input before a tool runs.

In the runner-based code you will notice a `history` list updated on every turn, and it may look redundant. Please leave it in place. When tool input cannot be parsed, a `ValueError` interrupts iteration and we continue with a new runner. The Python runner exposes no `params` read, so our mirrored list is what the replacement starts from.

Our dependency floor is `anthropic` 1.1.0. From that release on, the runner resumes a `pause_turn` response itself, which is why the runner code contains no resume logic. The manual module still appends a paused turn and re-sends it. When a user reports a text answer that stops mid-sentence, expect no exception in the logs, because the runner treats a truncated text answer as the final message.